**If we move from api.anthropic.com to Claude Platform on AWS or to Google Cloud, do I have to rewrite the payload for creating external keys?**

No. Create External Key (`POST /v1/organizations/external_keys`, a beta endpoint of the Claude API) creates an organization-owned CMEK config that points to a KMS key. You can call it through `api.anthropic.com`, Claude Platform on AWS, or Google Cloud (Anthropic managed), and Anthropic's example requests send the same JSON body on all three:

```json
{
  "provider_config": {
    "kms_arn": "arn:aws:kms:us-east-1:111122223333:key/abcd1234-5678-90ab-cdef-000011112222",
    "type": "aws"
  },
  "user_profile_id": "uprof_01SDCCSbTxrXDpWc1phhtcfK"
}
```

What changes is the URL and some headers. The direct API takes an API key as a bearer token, AWS uses SigV4 signing plus `x-amz-security-token` and `anthropic-workspace-id` headers, and Google Cloud takes a gcloud access token.